**I just took on a new engagement. How do I set it up as its own matter in the litigation-legal plugin, and what gets created?**

Run the `new` subcommand of the `matter-workspace` skill with a slug for the matter:

```
/litigation-legal:matter-workspace new acme-msa-2026
```

In Anthropic's litigation-legal plugin (anthropics/claude-for-legal), this creates a fresh matter workspace. The skill has Claude conduct a short intake interview, then write `matter.md` at `~/.claude/plugins/config/claude-for-legal/litigation-legal/matters/<slug>/matter.md`. Claude also seeds two companion files in the same folder: `history.md`, the dated log for the matter, and `notes.md`, for free-form working notes. Matter workspaces must be enabled for this to run; they are off by default.